**My Java service forwards custom headers from end users into Claude API calls with `putAdditionalHeader()`. These methods only add extras, so they can't interfere with anything, right?**

They can interfere. In the Anthropic Java SDK, the `putAdditional` builder methods, such as `putAdditionalHeader()`, `putAdditionalQueryParam()`, and `putAdditionalBodyProperty()`, set undocumented request parameters, and they carry two risks.

First, a value passed to one of them can replace a value that the client itself sets, a header for instance. Second, if the same name was already set on the builder, the SDK can send both values in the request.

For security reasons, use these methods only with trusted input data. Headers supplied by arbitrary end users don't meet that bar, because a user could pick a name that the client or your own code already sets.